**Q: If I ask the commerce-agents merchant agent for a promotion on a couple of named listings but forget to say how much off or when, does it come back with questions or go ahead?**

It is meant to go ahead. Anthropic's pricing-promotions skill tells Claude to stage a promotion requested on named listings in the same turn. With no depth or no dates given, Claude uses the smallest depth that meets the goal and the nearest window that fits your words, and names both in its text along with any reservation, such as thin stock. You then decide from the preview of the staged change. An open-ended or storewide discount is handled differently: the skill has Claude raise it as a question instead of filling it in.